`chatClient.isFileTransferEnabled()` reports whether file transfer is enabled for chat in the Zoom Video SDK for Web. The chat guide of the partner-built Zoom plugin, in the anthropics/knowledge-work-plugins repository, says to check it before sending files. The guide's `ChatManager` class does so at the start of its `sendFile` method and throws when the result is false.

```javascript
if (!this.chatClient.isFileTransferEnabled()) {
  throw new Error('File transfer is disabled');
}
```